Under the Claude Enterprise HIPAA configuration, a member on an outdated Claude Desktop may see an **Update required** dialog that says to ask their administrator. The fix is for the administrator to push every new version through a device management tool. On Windows installs from the `.msix` package and on macOS, an **Update now** button replaces that message after the newer version reaches the device. Members get this form of the dialog when the administrator has turned off automatic updates with the `disableAutoUpdates` key.